Every Monday, the communications officer of a bus company has to find last week's service notices, correct a few of them, write new ones and put them live. The clicking through menus takes longer than the writing. His company keeps its site in Adobe Experience Manager (AEM), and the Adobe Experience Manager plugin in the Claude marketplace addresses this kind of work. According to its listing, the plugin lets users create, edit, search and publish pages and content fragments in AEM "simply by describing what you need instead of navigating the user interface." With the plugin added to Claude, he would state the task in words, for example which notice to find and what to change in it. The listing says that all such changes respect his AEM permissions.